**Q: I'm writing a parser for the response I get after updating a federation issuer in the Claude API. Which fields should I expect?**

A successful `POST /v1/organizations/federation_issuers/{federation_issuer_id}` returns a `FederationIssuer` object, which describes an external OIDC identity provider, with `type` set to `"federation_issuer"`. It includes these groups of fields:

- Identity and settings: `id`, `name`, `issuer_url`, `jwks`, `check_jti` and `max_jwt_lifetime_seconds`.
- Key polling: `jwks_polling_disabled_at` and the `poll_status` object.
- History: `created_at`, `updated_at` and `archived_at`, with `created_by_actor_id`, `updated_by_actor_id` and `archived_by_actor_id`.

The `poll_status` object looks like this:

```json
{
  "consecutive_failures": 0,
  "last_fetched_at": "2019-12-27T18:11:19.117Z",
  "next_poll_at": "2019-12-27T18:11:19.117Z"
}
```

The request parameter is `jwks_polling_disabled`, while the response field is the timestamp `jwks_polling_disabled_at`.